**What a failed classifier request looks like in Claude Code**

Auto mode in Claude Code depends on requests to a classifier model that reviews actions, and such a request can fail. Most of these failures are transient. The exception to watch for is Amazon Bedrock, where the failure can keep recurring for as long as your account is unable to invoke the model involved. You can recognize the situation by its message, which names a model and states that auto mode "cannot determine the safety" of an action.